**`block.isText()` and `block.isToolUse()`**

`block.isText()` and `block.isToolUse()` identify the type of each block in `response.content()`, the content of Claude's reply. The `processQuery` function of the example Kotlin Model Context Protocol (MCP) client, which uses protocol version 2025-11-25, sorts blocks with them. Text from `block.text().get().text()` goes into the final output list `finalText`. Tool requests are gathered as `ToolUseBlock` objects through `block.toolUse().get()`. With no tool-use blocks present, the function returns the collected text joined with newlines.

```kotlin
val toolUses = mutableListOf<ToolUseBlock>()
response.content().forEach { block ->
    when {
        block.isText() -> finalText.add(block.text().get().text())
        block.isToolUse() -> toolUses.add(block.toolUse().get())
    }
}

if (toolUses.isEmpty()) return finalText.joinToString("\n")
```